**Sending text and files from Claude Code to a Telegram chat**

Each attachment that the Claude Code Telegram plugin sends may be at most 50MB. Files listed by absolute path in `files` arrive as separate messages after the text, which is split into chunks automatically. A `.jpg`, `.png`, `.gif` or `.webp` image shows up as a photo with inline preview, while any other type becomes a document. Passing a message ID as `reply_to` produces native threading. All of this goes through the `reply` tool, whose core arguments are `chat_id` and `text` and whose result is the ID or IDs of the sent messages.